Before adding anything to Claude, a marketing operations lead at a software company wants to know exactly what he would be getting, and whether it covers writing, building, fixing and checking emails.

The Email Design & Copy - Automations.app plugin in the Claude marketplace includes seven skills, each a named capability for one kind of email task:

- `design-email`: complete branded emails from a website URL
- `design-lifecycle-email`: messages tied to a lifecycle stage or customer event
- `design-promo-email`: sales, launches and other promotions
- `edit-email-html`: revising or converting existing material
- `prepare-poptin-campaign`: Poptin Campaign import packages, after the user opts in
- `qa-email-html`: reviewing HTML without sending anything
- `write-email-copy`: subject lines, body copy and other wording

Three skills design new emails, one edits, one packages for Poptin, one reviews and one writes copy.